# Runbook: returning to an earlier prompt in Claude Managed Agents (Python)

**Applies to:** a service ported from the Claude Agent SDK to Claude Managed Agents (beta, header `managed-agents-2026-04-01`). On Amazon Bedrock, consult Claude Managed Agents for Amazon Bedrock first, because parts of the migration guidance don't apply as written.

**Background.** Instructions once spread over `system_prompt` and the `CLAUDE.md` hierarchy now sit in one `system` string on the agent, for example `system="You are a concise weather assistant."` passed to `client.beta.agents.create(...)`. Any update that changes the agent, a prompt edit included, creates a new server-side version.

**Step 1. Reuse what exists.** The agent and its environment are each created once and shared by many sessions, unlike `ClaudeAgentOptions(...)`, which the SDK rebuilt on each run. A rollback needs neither to be recreated.

**Step 2. Pin new sessions to the earlier version.** Here `known_good_version` holds a value recorded earlier from `agent.version`. Pinning is what allows a rollback, or a promotion, with no deploy.

**Step 3. Smoke-test.** Open the event stream before sending the `user.message`, print the agent's text, and stop only on an idle event whose stop reason is `end_turn`.

```python
session = client.beta.sessions.create(
    agent={"type": "agent", "id": agent.id, "version": known_good_version},
    environment_id=environment.id,
)

with client.beta.sessions.events.stream(session.id) as stream:
    client.beta.sessions.events.send(
        session.id,
        events=[{"type": "user.message",
                 "content": [{"type": "text", "text": "Introduce yourself."}]}],
    )
    for event in stream:
        match event.type:
            case "agent.message":
                print("".join(b.text for b in event.content if b.type == "text"))
            case "session.status_idle":
                if event.stop_reason and event.stop_reason.type == "end_turn":
                    break
```

This loop fills the role of the SDK's `agent.query(...)` and `agent.receive_response()`. If the agent declares custom tools, add an `agent.custom_tool_use` case that runs the tool and replies with its result.